**Q: I assumed there'd be one standard score that tells me whether Claude's summary is good. Why can't I find it?**

Summarization often has no such score. The Claude Cookbook guide "Summarization with Claude" (August 7, 2024) calls evaluating summary quality a notoriously challenging task. Unlike many other natural language processing tasks, it often lacks clear-cut, objective metrics, and it can be highly subjective, since different readers value different aspects of a summary. What counts as the "best" summary also shifts with three things: the specific use case, the target audience and the desired level of detail. Someone skimming a lease for its gist and someone studying its terms closely could reasonably prefer different summaries of it. The guide therefore explores several evaluation approaches instead of relying on one number.